On the office network, Arjun can't turn on fast mode in Claude Code, though it works from home. The office firewall blocks direct connections from laptops to `api.anthropic.com`, and he has been switching to his phone's hotspot to get around it.

Claude Code makes a fast mode availability check, and that check sends a direct request to `api.anthropic.com`. For networks that block this request, setting `CLAUDE_CODE_SKIP_FAST_MODE_NETWORK_ERRORS` to `1` makes Claude Code treat a failed check as available. On Windows CMD:

```batch
set CLAUDE_CODE_SKIP_FAST_MODE_NETWORK_ERRORS=1
claude
```

The variable doesn't override an organization's decision. Claude Code still honors a "disabled by your organization" response. For a proxy that intercepts the check's request rather than refusing it, the variable that fits is `CLAUDE_CODE_SKIP_FAST_MODE_ORG_CHECK`.